Some research projects are poorly served by the usual ways of scoring impact. A project may target a specific underserved need, have a core value proposition that standard metrics overlook, sit in an emerging area with no established norms yet, or cut across traditional boundaries. In these cases a scientist can propose a metric of their own instead of using the basic science, technology development or invention framework. That guidance is Phase 4 of the Optimization Function Selection reference, part of the scientific-problem-selection skill in Anthropic's bio-research plugin.